"Do I lose my stuff if the model I picked goes away?" A nursing student on Claude's Free plan asked a classmate this after hearing that the model she had selected for her study sessions was being taken off the menu.

Anthropic's changelog entry of Oct 29, 2026 addressed that worry directly. The model in question was Claude Haiku 4.5, which was removed that day from the model selector, the menu for choosing a Claude model, for Free, Pro, and Max users. The entry read: "If Haiku 4.5 is your selected model, you're switched to Haiku 5.5, and nothing is deleted." Since Haiku 4.5 was her selection and Free was one of the affected plans, she was moved to Claude Haiku 5.5, its replacement in the menu. On her question about losing things, Anthropic's stated answer was that nothing was deleted.